**Four mistaken beliefs about prompt caching in Python batch jobs**

Prompt caching stores a repeated prompt prefix so that later Claude requests can reuse it. Developers who combine it with the Message Batches API from the Python SDK may hold these beliefs.

**"The default 5-minute cache is fine for batches."** It is often too short. A batch request commonly needs anywhere from 5 minutes to 1 hour to complete, and for that reason the 1-hour cache is typically the better choice and can raise the number of hits.

**"Submitting everything together is the cheapest approach."** The most cost-effective use of the 1-hour cache has two stages. After grouping the requests that share a prefix, send a batch with just one of them, carrying the prefix and a 1-hour cache block, so that the prefix gets written to the 1-hour cache. The remaining requests follow as soon as that batch is done. Hits in batches are best-effort.

**"The second stage can go out right after the first."** It should wait for the first job to complete, and you have to monitor the job to know when that happens.

**"An `AttributeError` means my SDK lost caching."** The message `AttributeError: 'Beta' object has no attribute 'prompt_caching'` typically follows an SDK upgrade or comes from an outdated example. The feature is on `client.messages`, with no beta prefix:

```python
# Outdated
client.beta.prompt_caching.messages.create(**params)

# Use instead
client.messages.create(**params)
```